# Postmortem: a federation rule on `azp` that no Entra token could satisfy

**Summary.** A Container Apps job using an Azure managed identity could not obtain a Claude API access token through Workload Identity Federation (WIF). Every exchange of its Microsoft Entra token ended in `401` `authentication_error` with the message `Authentication failed`.

**Investigation.** That response is opaque by itself, so the engineer looked up the deny reason on the Claude Console's authentication history page (`platform.claude.com/keys/workload-identity?tab=history`). She then decoded the job's Entra token and worked through the four most common Azure-side causes: issuer, token lifetime, audience and claim name.

**Finding 1: token version.** The team had registered its federation issuer (Anthropic's record of who signs the tokens) for v2.0 tokens:

```json
"issuer_url": "https://login.microsoftonline.com/<TENANT_ID>/v2.0"
```

This is the `iss` value that a v2.0 token carries, and Anthropic requires the registered `issuer_url` to be identical to the token's `iss` claim. The decoded token, however, showed a `ver` claim of `1.0`. A token with that version needs the v1.0 setup instead of the v2.0 one.

**Finding 2: claim name.** The federation rule (the set of claims a token must match) required `azp` to hold the identity's client ID. Entra v1.0 tokens put the client ID in `appid` and not in `azp`. A rule that depends on a claim missing from the token can never pass, so correcting the issuer alone would have left the job failing.

**Actions.**

1. Read `ver` in a decoded sample token before configuring the issuer or the rule.
2. Copy the decoded `iss` value into `issuer_url` without edits.
3. Write rules only against claims that the decoded token really contains. For a v1.0 token, the client ID claim is `appid`.